For a Zoom App to use an SDK method, three conditions have to hold: `config()` has already run, the method is among the capabilities passed to `config()`, and a matching OAuth scope is set in Zoom Marketplace. Some APIs may still be unsupported in the user's client version, so the app ought to inspect `unsupportedApis` in the response and degrade gracefully. Together these make up the four initialization rules that the Zoom plugin's zoom-apps-sdk skill sets out for the Zoom Apps SDK.